Telling a Claude Managed Agents agent where an MCP server lives is separate from giving it credentials for that server. Authentication belongs in a vault, a resource that contains credentials and is attached by the session. The server's type, name and URL belong on the agent, in the top-level `mcp_servers` array. This `POST /v1/agents` body, sent with the `managed-agents-2026-04-01` beta header, declares one server with no auth:

```json
{
  "name": "MCP Agent",
  "model": "claude-opus-5-6",
  "mcp_servers": [
    { "type": "url", "name": "my-tools", "url": "https://my-mcp-server.example.com/sse" }
  ],
  "tools": [
    { "type": "mcp_toolset", "mcp_server_name": "my-tools" }
  ]
}
```